# Worked example: the error says message 3, but the block is in message 4

A developer's app on `claude-opus-5-5` talks to the Claude API through a library that can't pass `thinking.block_binding.prefix_mismatch_behavior`. After the app edited an earlier message, a thinking block failed the prefix check, the API's test that nothing ahead of a block has changed. The stored history:

| Array index | Role | Content |
|---|---|---|
| 0 | user | question |
| 1 | assistant | thinking, text |
| 2 | user | follow-up (edited later) |
| 3 | user | extra detail |
| 4 | assistant | thinking, text |
| 5 | user | new question |

The 400 error, "The block is bound to a different conversation", points at `messages.3.content.0`, yet index 3 holds no thinking. The error treats a second consecutive message of one role, or a `role: "system"` message, as part of the message preceding it. Indexes 2 and 3 count once, so index 4 is reported as 3. The `path` of an `input_transformations` entry works differently and counts each message separately.

Being unable to send the setting is one reason to remove thinking manually. There are two others. After you delete a secret, personal data or injected text, `"drop_block"` would leave the thinking in your stored history. When thinking is off (`"disabled"` or `"between_tools"`), `"drop_block"` would require `"adaptive"`, enabling thinking and adding output tokens.

Normally you delete the named block plus each later `thinking` and `redacted_thinking` block; otherwise the error moves on to the next invalid one. This history has two user messages in a row, so all such blocks go:

```python
THINKING = ("thinking", "redacted_thinking")

for message in messages:
    if isinstance(message["content"], list):
        message["content"] = [
            b for b in message["content"] if b["type"] not in THINKING
        ]
```

All remaining blocks stay. The developer resends the request and never restores what was removed.